**Questions and answers: Claude extended thinking problems that raise no error**

Extended thinking gives Claude a fixed thinking budget through `budget_tokens`. It is stable on the Claude API, Amazon Bedrock (bedrock-runtime included), Claude Platform on AWS, Microsoft Foundry, and Claude Models on Google Cloud in both the Anthropic managed and Google managed forms. The problems below show up as unexpected behavior in requests that succeed.

*Why did my response arrive without a thinking block?*
The assistant turn in progress probably didn't begin with one, and in that case the API serves the request with thinking off. Look for code that removes the block during a tool loop, or for a request that ends with a prefill. Return the assistant turn complete, with its thinking block first.

*Why is there thinking at the beginning of a turn but none after tool results?*
That is what extended thinking does without the `interleaved-thinking-2025-05-14` beta: one round of thinking at the start of the turn. Send the beta on a model where interleaving works. Claude Opus 4.6 disregards it, so adaptive thinking is the route on that model.

*I changed effort and the thinking stayed the same. Why?*
Depth of thinking under extended thinking comes from the budget, so adjust `budget_tokens`. On Claude Opus 4.5, effort influences the whole response and operates alongside the budget.

*What made my cache hits fall to zero mid-conversation?*
Check whether `budget_tokens` changed between requests. The cached prompt includes that value, and a different number causes cached messages to miss. Choose one budget and hold it until the conversation ends.